**Briefing: Fred, the Fireflies AI Assistant**

*What it is.* Fred is the AI assistant made available with the Fireflies connector for Claude, which gives Claude a user's Fireflies meetings. For bigger jobs, Claude can pass Fred a question or a task, and Fred carries out the work itself.

*What it draws on.* The Fireflies listing says that Fred reads dozens of meetings at a time and compares what was said across them. It also brings in the apps that the user has connected, with Slack, Gmail and Notion given as examples, along with the user's calendar and the web.

*What comes back.* Fred's output, as the listing describes it, is finished work in one of several forms: an answer, a report, a brief, a follow-up draft or a PDF. When the user asks it to, Fred also acts. It can send a message, book a meeting or update a record in a connected app.

*How sessions run.* Fred works in the background. That lets Claude keep several Fred sessions going at once and ask follow-up questions within the same session. A session that the user began in the Fred app can be picked up by Claude too.

*Conditions.* Using Fred requires leaving the Fred permissions checked at the time of connecting. Fred sessions can use the user's AI credits.